**Older extended thinking code meets a Claude 4.7 model**

Code written for extended thinking stops working once it targets Claude 4.7 or a newer model: the Claude API returns a 400 `invalid_request_error` because `thinking: {"type": "enabled"}` is unsupported there. Thinking on these models is shaped by adaptive thinking together with an effort level, for example:

```json
{
  "thinking": {"type": "adaptive"},
  "output_config": {"effort": "high"}
}
```

Switch the type to `adaptive`, then adjust thinking behavior through `output_config.effort`.